reels-editor-handoff is a skill in Instagram Reels Skills - Automations.app, a plugin found in the Claude marketplace. It compiles the materials for an Instagram Reel into a practical editing handoff. Those materials are the approved Reel script, the shot list, assets, captions, sound, exports and acceptance tests. Like the plugin's other skills, it is instruction-only.